A property insurer's quoting portal has a C# backend, and autocomplete offers nothing for keeping a conversation on the server. A sister team sees the same gap in PHP.

An older SDK release would explain it. Message threads, the Messages API beta (header `message-threads-2026-08-12`) that lets later requests send only new messages, need these Anthropic SDK versions or later:

| SDK | Minimum release |
| --- | --- |
| C# `Anthropic` | 13.2.0 |
| Java | 3.2.0 |
| Go `github.com/anthropics/anthropic-sdk-go/v2` | v2.2.0 |
| Python `anthropic` | 2.2.0 |
| Ruby | 2.2.0 |
| PHP | 1.2.0 |
| TypeScript `@anthropic-ai/sdk` | 1.2.0 |

Earlier releases lack three things together: the thread helper, the `thread` request parameter and the tool runner's `thread` option. The portal team therefore needs C# `Anthropic` 13.2.0 or newer, and the PHP team needs 1.2.0 or newer.